**Bug reports that nobody investigates**

Ivana maintains a mobile app, and testers post crash reports in a Slack channel without tagging anyone. Claude is in the channel and sometimes answers simple questions, yet it never digs into a crash. She has been tagging it by hand under each report.

In Claude Tag, deeper work happens in a working session, which Claude starts in a message's thread when the message needs investigation, tools, or a longer exchange. Under the default **Respond automatically** option, Claude starts one for an untagged message only when someone in the channel has told it to pick up that kind of work.

Ivana can give that instruction in the channel:

```
@Claude remember for this channel: investigate crash reports without waiting to be tagged
```

Claude saves the instruction to channel memory and applies it to everyone's messages there.